# Code review: registering a Google Cloud Storage bucket in Python

A teammate submitted this Python SDK script. It uses the Admin API to register a bucket for customer-owned storage, the part of Enterprise Frontier Safeguards (beta) that keeps a workspace's Sealed Safety Data in your own cloud account.

```python
client = anthropic.Anthropic()

storage = client.beta.organization.external_storage.create(
    display_name="Claude retention",
    provider_config={
        "type": "gcp",
        "project_number": "acme-claude-storage",
        "bucket_name": "Google_Claude_Retention",
        "region": "us",
    },
)
```

**`type`:** This one is right. Google Cloud buckets use `gcp`.

**`project_number`:** `acme-claude-storage` is a project ID, and Anthropic refuses an ID in this field. Send the project's number, written as a string.

**`bucket_name`:** Capital letters and underscores fall outside the allowed characters, which are lowercase letters, digits, and hyphens. Lowercasing wouldn't be enough, because the name can't contain `google` or start with `goog`. Keep it between 3 and 63 characters, begin and end it with a letter or digit, and choose a new name, since a Terraform file creates the bucket in a later step.

**`region`:** The field needs one supported region. Dual-regions and multi-regions don't qualify. The **Connect storage** dialog in the Claude Console lists the choices. When a request fails with the error code `unsupported_region`, switch to `us-east5` or another region from that list.

**Missing output:** The script discards the `id` that later steps depend on. Print it along with the status.

The corrected version:

```python
client = anthropic.Anthropic()

storage = client.beta.organization.external_storage.create(
    display_name="Claude retention",
    provider_config={
        "type": "gcp",
        "project_number": "123456789012",
        "bucket_name": "acme-claude-retention",
        "region": "us-east5",
    },
)

print(f"id: {storage.id}")
print(f"status: {storage.status.type}")
```